Analyzing data, then writing a doc together with a teammate, then presenting it as slides: that sequence makes up the real project Anthropic chose for showing Claude Opus 5.5 in use at work. Viewers follow one piece of work from its analysis through to its presentation. The walk-through belongs to "Opus 5.5 for Work," an on-demand webinar featuring Anthropic's Amelia Pedone, Nathan Wu and Nicholas Lin.